A 48,213-byte Word document uploaded through `claude-ai` on the `web` client can reach an Inference hooks AI security server as description only. The file frame carries `type` `"file"`, `request_id`, `tenant_id`, `session_id`, `actor`, `source`, `metadata`, and this `file` object:

```json
{
  "file_name": "q2-report.docx",
  "media_type": "application/vnd.openxmlformats-officedocument.wordprocessingml.document",
  "size_bytes": 48213,
  "sensitivity_labels": {
    "type": "found",
    "labels": [
      {
        "type": "mip",
        "label_id": "33333333-3333-3333-3333-333333333333",
        "entra_tenant_id": "44444444-4444-4444-4444-444444444444"
      }
    ]
  },
  "content": { "type": "not_sent", "reason": "not_enabled" }
}
```

File checks are in beta and limited, like all Inference hooks, to Claude Enterprise organizations. This is the shape a frame takes while **Send file content** is off.